**Q: Does Reddit MCP Buddy just pull lists of posts, or can it go deeper, into comment threads and the people posting?**

It goes deeper in three ways. Reddit MCP Buddy, a plugin that brings Reddit into Claude Desktop, can get the full details of a post, and those details include the comments. It can also analyze Reddit user profiles, with the user's karma and post history. Third, its Claude marketplace listing says it helps you "Understand Reddit culture and terminology," which is useful if Reddit's jargon is unfamiliar. Among the plugin's five tools are `get_post_details`, `user_analysis` and `reddit_explain`, whose names line up with these three capabilities.